`max_tokens` can be set high on Claude Messages API requests with no rate limit downside. The output tokens per minute (OTPM) limit applies in real time and counts only tokens that the model generates, so the size of the setting is not what gets counted. In the Java and PHP SDKs the parameter is spelled `maxTokens`, and in the C# and Go SDKs it is `MaxTokens`.